**Enterprise Admin Console sign-in and open chats in VS Code**

Signing in to an Enterprise Admin Console organization, one managed in Anthropic's console of that name, restarts the open Claude Code chats in VS Code. Version 2.1.336 (December 3, 2026) changed this restart so that it happens without waiting for background tasks. A notice names the tasks that stopped, so the user can see which ones were affected.